`MessageBatchIndividualResponse` is the Anthropic Java SDK class for one request's entry in the results of a Claude Message Batches API batch. `customId()` says which request it belongs to. `result()` offers four accessors, `succeeded()`, `errored()`, `canceled()` and `expired()`, each checked with `ifPresent`.

```java
String id = response.customId();
response.result().succeeded().ifPresent(ok -> System.out.println(id + ": succeeded"));
response.result().errored().ifPresent(failed -> System.out.println(id + ": errored"));
response.result().canceled().ifPresent(canceled -> System.out.println(id + ": canceled"));
response.result().expired().ifPresent(expired -> System.out.println(id + ": expired"));
```